A product lead at a recipe app is preparing to switch her team to one of Anthropic's Mythos-class models. A teammate asks whether Anthropic staff can browse the stored prompts whenever they like.

Under Anthropic's retention policy for covered models (Mythos-class models and similar future models that Anthropic designates), effective June 9, 2026, prompts and outputs are kept for 30 days, but by default no Anthropic personnel can read the retained conversations. Human review can occur only through a controlled access path, for example when automated trust and safety systems flag content for potential harm. Only a small set of approved reviewers can perform such a review. Every instance of access is recorded in a tamper-proof log that the reviewers cannot suppress or modify. She can tell her teammate that review is possible, and that it is limited and logged in these ways.